# Worked example: moving a TypeScript service to Claude Models on Google Cloud (Anthropic managed)

A service currently calls the direct Claude API at api.anthropic.com with `@anthropic-ai/sdk`, and `ANTHROPIC_API_KEY` is set in its environment. The team wants the same first-party Claude API served through Google Cloud, using Google credentials configured in code.

**Picking the package.** `@anthropic-ai/vertex-sdk` is one candidate, but it serves the `:rawPredict` publisher-model API. The package for Claude Models on Google Cloud (Anthropic managed) is `@anthropic-ai/google-cloud-sdk`. It exposes the full Anthropic API surface, and its authentication is a Google bearer token.

**Rethinking credentials.** The existing API key does not carry over. `AnthropicGoogleCloud`, the package's client, never reads `ANTHROPIC_API_KEY`, `ANTHROPIC_AUTH_TOKEN` or profile config files, and it sends no `Authorization` header other than the Google bearer token.

**Supplying Google credentials.** To override the default credential chain, the team passes a `GoogleAuth` instance from `google-auth-library`:

```ts
import { AnthropicGoogleCloud } from '@anthropic-ai/google-cloud-sdk';
import { GoogleAuth } from 'google-auth-library';

const client = new AnthropicGoogleCloud({
  project: 'my-gcp-project',
  workspaceId: 'wrkspc_...',
  googleAuth: new GoogleAuth({ scopes: 'https://www.googleapis.com/auth/cloud-platform' }),
});
```

An `AuthClient` from the same library is accepted too, through the `authClient` option. Passing a `GoogleAuth` or `AuthClient` is also the route to take if the team later switches to impersonated credentials.